EFS (Enterprise Frontier Safeguards, in beta) depends on customer-owned storage: Sealed Safety Data, the encrypted prompts, responses and model reasoning, is written to a bucket that you own, and Anthropic doesn't retain your prompts and responses. A Claude workspace that stops using customer-owned storage therefore leaves EFS. A workspace on Anthropic-managed storage, where Anthropic stores encrypted copies of prompts and responses, isn't on EFS.